**Estimating the price of an edit deep in the history**

A solar installer's design assistant carries long conversations with prompt caching, and Claude's responses include thinking blocks. The developer must turn a slow shading-simulation call from turn six into an ordinary call with one final result, and asks whether the later turns stay unaffected.

They don't. On the Messages API, the edits that convert async calls, such as replacing a first result and removing late results, invalidate the prompt cache from the first edited message on. Editing turn six affects the cache for everything after it; removing the wait tool as well would invalidate it from the start. Since responses contain thinking blocks, the edits can also fail the prefix check. If the error's fix names only one call, convert that call and leave the others as they are.